**Q: So a stranger messaged me out of the blue about Anthropic shares, said the spots are exclusive and close Friday, and wants crypto. My gut says something's off. What are the red flags here?**

Your message matches four warning signs that Anthropic tells people to be especially cautious about. The first is unsolicited contact offering Anthropic shares, whether by email, social media or messaging apps. The second is a claim of "exclusive" or "limited-time" access to the stock. Third comes pressure to invest quickly, which the Friday deadline creates. The fourth is a request to pay by cryptocurrency, wire transfer or another hard-to-trace method. Anthropic encourages extreme caution with this kind of outreach, and in the United States you can report suspected fraud to the Securities and Exchange Commission (SEC).